**Q: Security review time for our Microsoft Foundry setup in Claude Desktop on 3P. A colleague says `login.microsoftonline.com` is always mandatory. Is it, and what else is provider-specific?**

For the Microsoft Foundry provider, Claude Desktop on third-party (3P) needs `login.microsoftonline.com` for Entra ID auth only when devices use interactive sign-in. Your colleague's claim holds for that sign-in method and not for every Foundry deployment.

The other provider host is the one for model inference, `<resource>.services.ai.azure.com`, and conversation content goes there. If you set `inferenceFoundryBaseUrl`, the host of that URL replaces it, so check the setting before you write the perimeter firewall rule and allow whichever host applies.